An IT administrator at a private equity firm has been asked to get a set of S&P Global finance skills running. She needs to know what data access they depend on and how that data reaches Claude.

The How to Use section of the S&P Global Plugin's README says the plugin and its skills require access to S&P Global data through one of two subscriptions: Capital IQ Pro or the S&P Global LLM-ready API. The same README's individual skill descriptions each list the LLM-ready API subscription as their requirement.

For the connection itself, the README says the LLM-ready API is easy to integrate in Claude or other applications via its MCP server, MCP being the open standard the skills are built on. The setup steps are at `docs.kensho.com/llmreadyapi/mcp/third-party/claude`.